The supplier-caused flag is a handoff contract in Anthropic's claude-for-manufacturing plugin, which lives in the anthropics/claude-plugins-official GitHub repository. A handoff contract defines the shape of the data that one skill emits and another consumes. This one stands at contract version 2. The `root-cause-capa` skill emits it and the `supplier-quote-request` skill consumes it, as part of Chain 5, which is titled "supplier-caused escape to alternate source".